Users of a chess coaching site pick a model from a dropdown, and the backend swaps only the model name. The developer believed that every other setting stayed equal, since the code never states how hard the model should reason.

An unset value does not mean the same thing everywhere. The effort parameter steers adaptive thinking, in which the model decides how much to think, and its default on the Claude API depends on the model:

| Model | Thinking | Default effort |
| :-- | :-- | :-- |
| Claude Fable 5.2 | Adaptive (always on) | `high` |
| Claude Opus 5.6 | Adaptive (always on) | `medium` |
| Claude Sonnet 5.6 | Adaptive (always on) | `medium` |
| Claude Haiku 5.5 | Adaptive | `medium` |

Moving to Claude Fable 5.2 therefore raises effort from `medium` to `high` unless the code sets it. Claude Haiku 5.5 is the only one listed without "always on".